**Claude already wrote its script and is just waiting on my function's output. Can I drop the `tools` list from the next API request?**

Keep it, and send the same `tools` array you used originally. In programmatic tool calling on the Claude API, Claude's code calls your tools from a code execution container and pauses until you return results. That paused code can resume only if the code execution tool (version `code_execution_20260120` or later) is still listed on the continuation request. Your own tools matter too: whatever definitions you include on this request are the ones available, both to Claude and to the running code, for the remainder of the turn.